Hana, a backend developer at an online marketplace, wants her agent to search company data, follow links between related records, and write its decisions to the place the business treats as authoritative. Her team already uses MongoDB, and she is unsure how to connect it and where the database credential would end up.

The notebook she needs is `CMA_with_mongodb_atlas.ipynb` in the Claude Cookbooks. It is the consolidated cookbook for giving a Claude Managed Agents agent a real database, used for retrieval, for graph traversal and as the agent's system of record. Claude Managed Agents is Anthropic's hosted runtime for stateful, tool-using agents. The notebook covers three ways to connect MongoDB to the agent: a host-side custom tool, a self-hosted sandbox and a self-hosted MCP server. For each path it shows where the credential lives, so Hana can compare the three before choosing one.